To track which farming cooperatives have asked for zero data retention (ZDR), the developer of a crop-planning advisor added a yes/no column to her database. All Claude API requests still share one workspace, and Anthropic has said these customers apply to it directly.

The column doesn't separate any traffic. On this path, Claude Platform requires two workspaces: one with ZDR for eligible end customers (the vendor's customers) and one with 30-day retention for everyone else. "Eligible" here means that Anthropic approved the end customer, so having asked or applied isn't enough. She creates and tests both workspaces, then routes by approval. Until Anthropic approves a cooperative, all of its requests to the models covered by the vendor's Platform Zero Data Retention terms go through the 30-day-retention workspace.